Two engineers on a fitness-coaching app disagree. One says Claude can no longer be told how random its workout suggestions should be, because the editor stopped offering the argument after the move to the `anthropic` Python SDK 1.x. The other says the server still takes it.

The answer depends on the API version. The sampling parameters `temperature`, `top_p` and `top_k` left the 1.x method signatures, but they did not leave API version `2023-06-01`, which is the version 1.x sends. There, each model decides: Claude Sonnet 4.6 accepts them, while Claude Opus 4.7 and later return a 400. For an accepting model, code that depends on the setting can send it with `extra_body={"temperature": 0.2}`.

On API version `2026-10-21`, sent by the 2.x SDK, the Claude API rejects all three parameters on every model, so that route ends there.